Two requests land on the same developer at a ski-resort booking company. A manager wants a wall display of how the Claude organization's security settings look right now. The security team wants to know whether its event store is missing any sign-offs.

The requests need different amounts of work in the Compliance API. The wall display only reports current results from the Security posture endpoint, so it does not need any comparison.

The security team's question calls for the daily check. Once a day, the job compares the attestation (sign-off) activities stored in the team's security information and event management (SIEM) system with the endpoint's current results. The comparison finds what the SIEM store lacks, and it sorts each security control into Match, Expected, or Look into, so the team can decide which mismatches need a person.